**Comparison: what happens to oversized visual input on each route into Claude**

Every position Claude reports, whether a bounding box, a click point or a UI element, is a pixel offset from the top-left corner of the image it processed. That image equals the one you sent only when yours was within the model's long-edge and visual-token limits. What the Claude API does with larger input depends on how it arrives.

| Route | Outcome when over the limits |
|---|---|
| Image block | Downscaled silently; coordinates refer to the smaller image |
| Image block with `"transformations": {"oversized_image": "error"}` | 400 error naming the size that fits |
| Screenshot as `tool_result`, `computer_toolset_20260801` or `browser_toolset_20260801` | Rejected |
| Screenshot as `tool_result`, earlier computer tool versions | Downscaled like any other image |

The first two rows differ by one setting. Adding `transformations` to the block trades an unnoticed resize for a visible failure, and the error message tells you which dimensions to resend.

The two screenshot rows call for the same handling despite their different outcomes. Resize the capture before returning it, then scale Claude's coordinates back up to the real screen.

PDFs fall outside the table because their processed size is not under your control. The service rasterizes each page, meaning it converts the page to pixels, at a size it chooses, so a box drawn around a chart on page three cannot be reliably mapped back to the document. When positions matter, rasterize the pages yourself and submit them as images. They then follow the image block rows above, with starting dimensions you know.